The code execution container is the sandbox where Claude's scripts run during programmatic tool calling, the Claude API feature in which Claude calls your tools from code. Two habits improve performance there. Keep using the same container when several requests are related, because reuse maintains state from one request to the next. Where possible, also group similar operations into a single code execution. The feature needs the code execution tool at version `code_execution_20260120` or later and a supported model such as Claude Opus 5.5.